# How to compare two 10-K filings with Claude and SubQuestionQueryEngine in Python

This recipe follows the Claude Cookbook notebook "SubQuestionQueryEngine" of March 1, 2024. It uses LlamaIndex with Claude Opus 5.5 in Jupyter, where `nest_asyncio.apply()` is needed for async queries. `SubQuestionQueryEngine` splits a complex query into sub-questions and sends them to tools, each of which wraps a query engine over one document. Here `lyft_engine` and `uber_engine` are vector-index query engines built on the first 100 pages of each company's 2021 10-K filing.

```python
from IPython.display import HTML, display
from llama_index.core import Settings
from llama_index.core.query_engine import SubQuestionQueryEngine
from llama_index.core.tools import QueryEngineTool, ToolMetadata
from llama_index.llms.anthropic import Anthropic

Settings.llm = Anthropic(model="claude-opus-5-5")

query_engine_tools = [
    QueryEngineTool(
        query_engine=lyft_engine,
        metadata=ToolMetadata(
            name="lyft_10k", description="Provides information about Lyft financials for year 2021"
        ),
    ),
    QueryEngineTool(
        query_engine=uber_engine,
        metadata=ToolMetadata(
            name="uber_10k", description="Provides information about Uber financials for year 2021"
        ),
    ),
]

sub_question_query_engine = SubQuestionQueryEngine.from_defaults(
    query_engine_tools=query_engine_tools
)
response = await sub_question_query_engine.aquery("Compare the investments made by Uber and Lyft")
display(HTML(f'<p style="font-size:20px">{response.response}</p>'))
```

**Watch the intermediate output.** In the notebook's recorded run, this query became four sub-questions, each answered on its own. The `name` given in `ToolMetadata` reappears as the label on each answer, so a line starting `[lyft_10k] A:` came from the Lyft tool and one starting `[uber_10k] A:` came from the Uber tool.

**Check what the answers rest on.** The sub-answers draw on context retrieved from the matching filing and open with wording like "Based on the context provided". One put Uber's 2021 investments at approximately $5.0 billion. Another reported that Lyft bought $3.8 billion of marketable securities and placed $0.5 billion in term deposits that year.

**Show the result.** The final answer text is the `response` attribute of the returned object, `response.response`. The last line of code wraps it in a 20px HTML paragraph for display in Jupyter.